At a freight brokerage, a recurring Claude job that summarizes shipments each morning kept firing after the operations project it belonged to had been removed. The developer who automated the removal suspects his script failed.

It may well have worked. The script calls Delete project in the Compliance API, which Claude Enterprise organizations use with a Compliance Access Key holding `delete:compliance_user_data`. On a project in the new projects experience, that delete ends some of the project's scheduled tasks, and others can keep running. A surviving task therefore doesn't show that the project still exists; a 200 from the delete means the project is gone.

The fix lies with the task's owner: the user who owns a scheduled task can delete it in claude.ai. The developer can add a step to his workflow that asks task owners to remove any jobs still running.